SDK samples, CLI samples and cURL samples that send `x-api-key` in the Claude Platform documentation all take their credential from `ANTHROPIC_API_KEY`. Set that environment variable to your Developer API key and these samples run as written. The exception concerns the key's scope: when the key is scoped to the organization, each Claude API sample also has to name a workspace, which it does with the `anthropic-workspace-id` header.